**If a Claude connector only asks me to log in halfway through a chat, do I have to start over or retype my request afterwards?**

No. With a connector that uses lazy authentication, meaning sign-in is deferred until a tool needs your account, the conversation picks up where it paused. Claude calls the connector's public tools without any sign-in prompt. Once you ask for something tied to your account, Claude calls a protected tool, the connector's MCP server refuses it, and a **Connect** card shows up inline in the conversation. You click **Connect** and sign in to the service in a popup. Claude then repeats that same tool call by itself with the new token, and the turn carries on with no context lost.

One exception: if your organization has Enterprise Managed Auth configured for that connector, a silent token exchange replaces the card.